**Which tools does the Cloverleaf integration expose to Claude? Exact names, please.**

The Cloverleaf integration for Claude provides six tools. In the order given on Cloverleaf's Claude marketplace listing, they are `fetch`, `fetchUserPersonalityDynamicsPairs`, `renderCoachingFocus`, `renderRelationshipDynamics`, `search` and `startCoachingPlan`. Two names begin with "fetch" and two with "render," and the multi-word names are written in camel case. The integration's advertised features include searching your organization, opening a colleague's personality and coaching profile, viewing relationship dynamics for two to four people, and starting an ongoing Cloverleaf coaching plan. Using the integration requires a Cloverleaf account with completed assessments.